**Entra error `AADSTS900971` on macOS**

`AADSTS900971` appears on macOS when a member signs in to the Microsoft 365 connector in Claude Desktop (Claude for Government). It means that the Microsoft Entra app registration has no redirect URI for macOS brokered sign-in, the path that opens the operating system's account picker instead of the default browser. An Entra administrator resolves it by adding this URI under **Mobile and desktop applications** in the app registration:

```
msauth.com.anthropic.claudefordesktop://auth
```